**What a listed managed agent reveals about itself**

Identity, configuration and timestamps all appear for the agent in the example output of the Claude API's `GET /v1/agents`, the Managed Agents beta's List Agents endpoint. Descriptive details are in `name`, `description` and `metadata`. Configuration sits in `system`, `model`, `tools`, `skills`, `mcp_servers`, `multiagent` and `execution_identity`. History is covered by `version`, `created_at`, `updated_at` and `archived_at`. The object is recognizable by `"type": "agent"` and its `agent_`-prefixed `id`.

```json
{
  "id": "agent_011CZkYpogX7uDKUyvBTophP",
  "type": "agent",
  "execution_identity": {"type": "service_account"},
  "metadata": {"foo": "bar"},
  "created_at": "2026-03-15T10:00:00Z",
  "updated_at": "2026-03-15T10:00:00Z"
}
```